A car-wash chain's booking service has a Java class that asks Claude to draft confirmation texts. After a merge, the compiler rejects the request object handed to `client.messages()`, although its class name, `MessageCreateParams`, looks correct. The import at the top of the file points to the beta package.

In the Claude API Java SDK, the client path that a class calls decides where its types come from. Two packages each define a `MessageCreateParams`, so the name alone settles nothing.

```java
// when the call goes through client.messages()
import com.anthropic.models.messages.MessageCreateParams;

// when the call goes through client.beta().messages()
import com.anthropic.models.beta.messages.MessageCreateParams;
```

This class calls `client.messages()`, so it needs the first line, and its other message types come from `com.anthropic.models.messages.*` as well. A class that calls `client.beta().messages()` takes its types from `com.anthropic.models.beta.messages.*` instead.